**How to run one prompt over several inputs with `parallel()` in Python**

These steps reproduce the stakeholder example from the Claude Cookbook notebook "Basic workflows" (December 19, 2024). It is sample code that demonstrates a concept, not production code.

First, define the helper. It relies on `llm_call`, a function the notebook imports from its `util` module to send a prompt to the LLM.

```python
from concurrent.futures import ThreadPoolExecutor

from util import llm_call

def parallel(prompt: str, inputs: list[str], n_workers: int = 3) -> list[str]:
    """Process multiple inputs concurrently with the same prompt."""
    with ThreadPoolExecutor(max_workers=n_workers) as executor:
        futures = [executor.submit(llm_call, f"{prompt}\nInput: {x}") for x in inputs]
        return [f.result() for f in futures]
```

Second, write one multi-line string per stakeholder group. The notebook uses four groups, and each string gives the group name followed by three bulleted concerns.

```python
stakeholders = [
    """Customers:
    - Price sensitive
    - Want better tech
    - Environmental concerns""",
    """Employees:
    - Job security worries
    - Need new skills
    - Want clear direction""",
    """Investors:
    - Expect growth
    - Want cost control
    - Risk concerns""",
    """Suppliers:
    - Capacity constraints
    - Price pressures
    - Tech transitions""",
]
```

Third, pass a single prompt string and the list to `parallel()`, and keep the returned list in `impact_results`. The prompt says "this stakeholder group" without naming a group, which lets the same text apply unchanged to all four inputs. The helper appends each input after the prompt behind the label `Input:`.

```python
impact_results = parallel(
    """Analyze how market changes will impact this stakeholder group.
    Provide specific impacts and recommended actions.
    Format with clear sections and priorities.""",
    stakeholders,
)
```

Finally, loop over the results. After each analysis, the loop prints a line of 80 plus signs so that the boundary between one group and the next is easy to see.

```python
for result in impact_results:
    print(result)
    print("+" * 80)
```